A university library has an agent cataloging donated manuscripts for hours at a stretch. Archivists open the progress page whenever they like. The developer wrote catch-up logic only for dropped connections, so a first visit shows an empty page until something new happens.

Claude Managed Agents (beta) streams only events emitted after a connection opens, which makes a first connection as blind to the past as a reconnection. The consolidation pattern, which merges a history fetch with the live stream, therefore runs on every connect. In Python:

1. Open `client.beta.sessions.events.stream(session_id=session_id)` first.
2. Call `client.beta.sessions.events.list(session_id=session_id)` second, so the two overlap.
3. Emit the history events, then the stream events, discarding duplicates by `event.id`.

Because of the overlap, an event can appear in both places, which is why the ID check matters. History events still lacking `processed_at` are skipped and left for the stream.